Suppose a developer has already run `ant auth login` on a laptop and now writes a Go program that calls the Claude API. No key needs to appear in the code, because Anthropic's Go SDK can pick up that login profile by itself. The same holds for someone who has set `ANTHROPIC_API_KEY` or `ANTHROPIC_AUTH_TOKEN` in the environment instead. Hardcoding a key is to be avoided, and for local work the recommended constructor is the one that takes no options:

```go
client := anthropic.NewClient()
```